# Worked example: valuing TechCorp with the Financial Modeling Suite skill

The Financial Modeling Suite is an example custom skill in the Claude Cookbook's Python notebook "Building custom Skills for Claude" (October 15, 2025). It covers discounted cash flow (DCF) valuation, sensitivity analysis, Monte Carlo simulation with probability distributions, and best/base/worst case scenario planning. The TechCorp test asks for the first two: a complete DCF model and a view of how variables move the valuation.

**Inputs in the prompt**

| Group | Values |
|---|---|
| Historical financials (last 3 years) | Revenue $500M, $600M, $750M; EBITDA margin 25%, 27%, 30%; CapEx $50M, $55M, $60M; working capital 15% of revenue |
| Projections | Revenue growth 20% for years 1-3, declining to 5% by year 5; EBITDA margin reaching 35% by year 5; terminal growth 3% |
| Market assumptions | WACC (weighted average cost of capital) 10%; tax rate 25%; net debt $200M; 100M shares outstanding |

**Outputs requested**

The prompt asks for an Excel file with revenue projections, free cash flow calculations, terminal value, a bridge from enterprise value to equity value, and a sensitivity table on WACC and terminal growth.

**Skills attached**

Since the deliverable is a spreadsheet, Anthropic's pre-built `xlsx` skill joins the custom one. This value goes in the `container` parameter of `client.beta.messages.create(...)`, where `modeling_skill_id` is the ID returned when the suite was uploaded:

```python
container={
    "skills": [
        {"type": "custom", "skill_id": modeling_skill_id, "version": "latest"},
        {"type": "anthropic", "skill_id": "xlsx", "version": "latest"},
    ]
}
```

**What to expect while it runs**

The notebook, whose default model is `claude-sonnet-5-5`, prints a notice before the call that a complex model like this one may need 1-2 minutes to generate.